**Give me the reading list. If I wanted to understand the standards under the Access Transparency transparency log end to end, how many documents is that?**

Four, all public:

- C2SP tlog-tiles (https://c2sp.org/tlog-tiles) and C2SP signed note (https://c2sp.org/signed-note) cover the wire formats for tiles, entry bundles, and checkpoints.
- RFC 9162 (https://www.rfc-editor.org/rfc/rfc9162) gives the Merkle tree, inclusion proof, and consistency proof algorithms.
- RFC 8785 (https://www.rfc-editor.org/rfc/rfc8785) defines the JSON Canonicalization Scheme used for leaves, the log entries that events become.

The log is Anthropic's signed, append-only record of an organization's Access Transparency events, read through the Compliance API. It is in beta, so its endpoints and response shapes can change.